**Giving up your own tenant admin access**

Stepping down from tenant-level administration in Claude for Government takes a second person. For example, an administrator who moves to other duties can't revoke their own access and has to ask a fellow administrator to handle it. The reason is a rule on the tenant administrator list: nobody can remove their own name, so another tenant administrator must perform the removal.